**Keeping multi-chain ETH and BNB balances separate**

Adding up a wallet's ETH across chains before comparing can mask a perfect Ethereum match behind an Arbitrum gap. To avoid that, native tokens like ETH and BNB are paired per chain, with DeBank's `chain` field mapped onto TRES Finance platforms. Summing is reserved for one case: DeBank has fewer entries for a symbol than TRES does. That order of per-chain first, aggregation as fallback, is the rule in tres-asset-balance-validation, a TRES Finance plugin skill for Claude Code.